"Claude on Google Cloud", the Claude Academy course on using Claude through Vertex AI, contains nine quizzes. Eight of them close the course's eight topic modules, one per module, with titles such as "Quiz on prompt evaluation" and "Quiz on tool use with Claude". The ninth is the final assessment quiz at the end of the course. The course also has a completion badge.